**Q: A teammate's Go code creates the Anthropic client with empty parentheses, and it still authenticates. How is that possible? I can't find a key anywhere in the repo.**

The key isn't supposed to be in the repo. In the Claude API Go SDK, the no-argument constructor resolves credentials from the environment:

```go
client := anthropic.NewClient()
```

It can pick up any of three credentials: the `ANTHROPIC_API_KEY` variable, the `ANTHROPIC_AUTH_TOKEN` variable, or a profile created with `ant auth login`. Your teammate's machine has one of these, so set up one of them on yours and the same line will work.

Leave the code as it is. This default form is the preferred one for local development, and an API key should not be hardcoded.